When a shift lacks a punch (a clock-in or clock-out time) and the business owner supplies it, the time has to be written into Gusto. Only owner-stated times qualify, and they are displayed to the owner before the write happens. The tool for this is `record_time`, used under those limits by Claude in the payroll-prep skill of Anthropic's Small Business plugin.